Before adjusting a product setting for her whole agency, Priya wants to know what the adjustment will do to the parks office, the licensing office and the records office. Each is its own organization in the agency's Claude for Government tenant, and her plan so far is to phone each office's administrator and take notes.

Priya is a tenant administrator, so the admin portal can answer the question for her. The tenant-level Config page includes a preview that shows how a change to a setting would affect each organization in the tenant. She reaches the page from the tenant view of the Claude for Government admin portal by going to **Settings > Config**. It is the same page where she sets tenant-wide defaults and locks settings so organizations can't change them.